Two colleagues at a marketing agency have been asked to get better at writing instructions for Claude. Ravi is an engineer who wants worked examples, while Sofia spends her day in spreadsheets and wants something less heavy.

Each has a matching prompt engineering tutorial. Prompt engineering is the craft of writing prompts that get good results from Claude. The evaluation set of the Claude Cookbook guide "Retrieval augmented generation" (July 2, 2024) names two tutorials that differ in weight and delivery. The GitHub tutorial covers prompt engineering concepts with examples. The Google Sheets tutorial is a lighter-weight version.

Ravi should take the GitHub tutorial, since it pairs the concepts with examples he can study. Sofia should open the Google Sheets version, which is the lighter of the two and lives in a tool she already uses. These were the two options listed as of July 2024.